The Zoom plugin's Android Lifecycle Workflow, a page in the plugin's Video SDK skill for Claude, opens its operational sequence with the token request. Step one reads: "Request token from backend using app auth context." The Android app therefore asks its backend for a token, using the app's auth context, before it initializes the Zoom Video SDK and before it joins any session. The plugin is kept in the partner-built folder of Anthropic's knowledge-work-plugins repository.